Writing shifts as a person's role does, so a saved voice profile benefits from regular updates. Claude Cowork can go back over 90 days of sent mail and Slack, fold new findings into the `/my-voice` skill, and preserve the rules the person entered by hand. One example runs every Sunday at 6:00pm under the title "Refresh /my-voice." This is set up as a scheduled task, either by asking Claude or by opening Scheduled in the sidebar.